The week after a recipe-planning app moved a partner off their own API key, the developer opens the Claude Console and sees the partner's request count climbing while the cost column hasn't moved. It looks like a reporting bug.

Both numbers are behaving as designed for Linked billing, a feature of the Claude Platform OAuth beta. Once a customer's requests are billed to them through their link, those requests add to **Requests** for their user profile on your User profiles page. They add nothing to **Your spend**, which measures only your own cost for that profile's requests, before Anthropic applies any credits. The page doesn't show what the customer paid. Its figures refresh about once an hour, and a request can take a few hours to appear.